On Windows, `reg query` can display a policy value while Claude Desktop on third-party (3P) reports its managed configuration as invalid or absent. This happens when the value's type is `REG_EXPAND_SZ` and it sits in machine policy. The app is unable to read such a value, yet still treats it as machine policy being present. Any configuration in `HKCU\SOFTWARE\Policies\Claude` is then ignored, which can leave the user at the claude.ai sign-in screen. The registry key to inspect for this conflict is `HKLM\SOFTWARE\Policies\Claude`.